Pasting the internal address of the style-guide server into claude.ai was the first idea at a translation bureau, but that address exists only on the office network. What should the Owner enter instead?

With an MCP tunnel in Claude Enterprise, a private Model Context Protocol (MCP) server gets a connector URL built from three pieces. Each tunnel has a tunnel domain, for example `abc123.tunnel.anthropic.com`. Each server has a route in the tunnel stack, and the route's name becomes a subdomain of that domain. The server's path comes last. A route named `docs` to a server with the path `/mcp` gives:

```
https://docs.abc123.tunnel.anthropic.com/mcp
```

The Owner substitutes the bureau's own tunnel domain and route name, then adds the connector under **Organization settings > Connectors**. Only Claude can send requests to a tunnel domain, so the test happens from Claude, not from a browser or `curl`.